Before a planned office move, Oren wants to confirm whether his company's Claude network restriction is actually active. He also hopes his script can flip it off for the weekend by changing a value it gets from the API.

The Get IP Allowlist endpoint handles the first wish only. The response from `GET /v1/organizations/ip_allowlist` contains an `enforcement` object whose `type` is `"enabled"` when the IP allowlist is enforced and `"disabled"` when it is not. A list that isn't enforced appears like this:

```json
"enforcement": {
  "type": "disabled"
}
```

The `enforcement` field is read-only. To turn enforcement on or off, Oren uses the organization's settings. The endpoint is in beta for Claude Enterprise and Claude Console organizations and needs the header `anthropic-beta: admin-ip-allowlist-2026-10-22`.